The team-habits checklist in the Claude Academy course "Introduction to Claude Tag" records current practice. For the channel you have chosen, you tick each habit that you and your teammates already carry out with Claude there. A full set of ticks is not expected: the course says plainly that it is fine if the team has not gotten to everything.